A person connecting an MCP connector in Claude may not yet have signed up for the product that the connector belongs to. The connector's author can let that person sign up in the course of connecting, with the Claude account they already hold. To offer this, the author adds Claude as a sign-in option for their product.